**Where to look in a latency report**

A reader who wants the outcome of Claude API latency work finds it early: the current speed opens the report and the results follow directly. Conditions come third, under what was assumed, and the breakdown of where the time goes comes fourth. Anyone curious whether a given option was considered turns to the fifth part, which records each option examined and its outcome. Remaining work and the next step close the document. This sequence is the report skeleton.